A stock sound-effects library stores no passwords for editors who registered with their Claude account. The developer assumes those editors can always come back the same way, and that some notice would arrive if one of them left Claude.

Neither assumption holds for Sign in with Claude, a beta service. Some people in Claude Enterprise organizations can't sign in with Claude, even if they signed up that way earlier. A person who deletes their Claude account can no longer sign in with Claude either, and Anthropic doesn't notify the app when that deletion happens.

Every account in the library therefore needs another way to log in. As for an editor whose Claude account is gone, the developer decides what happens to that editor's account in the product.